**Is it feasible to ship a plugin build on every Git tag but hold off on releasing it to staff?**

Yes. The Plugins API for Claude Enterprise organizations lets a CI pipeline upload each tagged build and decide separately when members are served it. Three conditions apply:

- The Enterprise Admin API key carries both `read:plugins` and `write:plugins`.
- The plugin is organization-owned.
- It lives in a `manual` marketplace.

The last one catches teams that work from Git: a marketplace synchronized from a Git repository accepts no uploads, so the pipeline can't target it. To see which marketplaces qualify, call:

```
GET /v1/organizations/plugin_marketplaces?owner_type=organization&source=manual
```

Holding builds back relies on pinning the plugin to a version, which is permanent.